**Coming from other Go iterators, I expected `Next()` and `Err()`. How is the Claude Managed Agents session tool runner meant to be driven?**

Range over `runner.All()` and inspect the error on each iteration. The runner is the value returned by `client.Beta.Sessions.Events.NewToolRunner`, which executes a session's allowed custom tool calls. Defer its `Close` first:

```go
defer runner.Close()
for _, err := range runner.All() {
    if err != nil && !errors.Is(err, anthropic.ErrSessionTerminated) {
        panic(err)
    }
}
```

The condition makes one exception. An error matching `anthropic.ErrSessionTerminated` under `errors.Is` is tolerated and doesn't trigger the panic. Every other non-nil error counts as a failure. The first loop value is discarded with `_` in this pattern, because only the error is checked.